A wedding-speech writing app is featured on a morning television show, and within minutes its traffic multiplies. Requests to Claude Opus 5.5 with `speed: "fast"` begin returning `429` errors, yet the `anthropic-fast-output-tokens-remaining` response header still shows tokens left. The developer suspects a bug.

The behavior is expected. These requests run in fast mode, the option for up to 2.5x higher output tokens per second, and fast mode has its own ramp limits in addition to its rate limit. After a sharp increase in fast mode usage, requests can return a `429` error even while the organization is under its fast mode rate limit.

Remaining tokens therefore do not guarantee that a request succeeds during a spike, and the app must handle `429` there too. Anthropic's SDKs retry fast mode `429` errors up to two times by default, which the Python SDK configures with `max_retries`.